The developer of a language-tutoring app is about to switch the model behind its grammar feedback. His organization has an agreement that Claude API prompts are not stored, and he treats the model change as irrelevant to it.

The choice of model can matter. Under legacy zero data retention (Legacy ZDR), Anthropic does not store prompts or responses at rest after the API response is returned, except to comply with law or combat misuse. A group of models that Anthropic calls Covered Models requires 30-day data retention and falls outside Legacy ZDR, unless the organization qualifies to use them with zero data retention.

Before switching, he should check Anthropic's model-specific data retention requirements, which list the Covered Models and the Legacy ZDR rule for each. His contract terms or Anthropic account representative give the most current information on what is ZDR-eligible.